A one-off script is written for a single use, while a tool can be picked up and run by anyone on the team. Jamf software engineer Nick Benyo drew that contrast when Anthropic asked what made a product click for his team, and he placed his team's builds on the tool side. His claim was that anything a person builds in Claude Cowork is reusable by default.